**What counts as a "prefill," and am I using one?**

*A migration review flagged my Claude Haiku 4.5 code for prefill before our move to Haiku 5.5. I don't know the term.*

A prefill is a final assistant turn in `messages` that the model continues. If your array ends like this, you have one:

```json
"messages": [
  { "role": "user", "content": "Name three fruits." },
  { "role": "assistant", "content": "1." }
]
```

Claude Haiku 4.5 accepts this when thinking is off, which is why your code has worked so far. Claude Haiku 5.5 rejects it with a 400 error, and turning thinking off doesn't change that. For Claude Haiku 5.5, the last entry in `messages` must be a user turn.